A short instruction such as "use atmospheric backgrounds instead of solid colors" or "avoid Inter and Roboto" makes Claude's design results better immediately, Anthropic reported on November 12, 2025. The difficulty is that specialized tasks require more context. Guiding a frontend well means covering typography principles, color theory, animation patterns and background treatment, stating which defaults to avoid and which alternatives to prefer. Anthropic discusses this under the heading "The steerability challenge" in "Improving frontend design through Skills".